Finding `code_execution_20250522` in a codebase means the integration uses the legacy version of Claude's code execution tool. That version supports Python only and was paired with the beta header `code-execution-2025-05-22`. Its replacements are `code_execution_20250825` or later, which support Bash commands and file operations and require no beta header. A current tool definition in the Python SDK looks like this:

```python
tools=[{"type": "code_execution_20250825", "name": "code_execution"}]
```